An engineering manager is deciding whether her team can build a long-lived product feature on a newly published part of the Claude platform, and she wants to know how stable it is before committing a quarter's work.

The part in question is the Tunnels API, served under `/v1/tunnels`, and it is in research preview. Two conditions come with that status. First, requests require a beta header that opts in to the preview:

```
anthropic-beta: mcp-tunnels-2026-06-22
```

Second, the Tunnels API may change without a deprecation period, meaning a stretch of time in which old behavior is marked for removal but keeps working. Her team therefore cannot count on such a period before a change arrives. She can plan for that by sending the `mcp-tunnels-2026-06-22` header on every call and setting aside time to adjust the code if the research-preview API changes.